A cloud administrator at a game studio, Yuki, needs to halt a bulk dialogue-drafting job that a colleague started by mistake. The studio reaches Claude through AWS, and the snippet on her team's wiki points at `api.anthropic.com` with a bearer key.

On Claude Platform on AWS, the beta Cancel a Message Batch call uses a regional host and AWS SigV4 request signing:

```bash
curl https://aws-external-anthropic.$AWS_REGION.api.aws/v1/messages/batches/$MESSAGE_BATCH_ID/cancel \
    -X POST \
    -H 'anthropic-version: 2026-10-21' \
    --aws-sigv4 "aws:amz:$AWS_REGION:aws-external-anthropic" \
    --user "$AWS_ACCESS_KEY_ID:$AWS_SECRET_ACCESS_KEY" \
    -H "x-amz-security-token: $AWS_SESSION_TOKEN" \
    -H "anthropic-workspace-id: $ANTHROPIC_AWS_WORKSPACE_ID"
```

Yuki supplies the region, the Message Batch ID, her access key pair, the session token and the workspace ID. She can cancel until processing ends, though in-progress, non-interruptible requests may still finish.